Every afternoon Yusuf, an executive assistant, has Claude find the relevant thread in his work Outlook and draft a reply. He then copies the text over, sends it himself, and adds the meeting to the calendar by hand. Write tools in the Microsoft 365 connector let Claude take those actions on a member's behalf.

With write tools, Claude can send email, manage drafts and calendar events, update mailbox settings, create and update files in OneDrive and SharePoint, and send messages in Microsoft Teams.

They are optional, and admins turn them on. A Microsoft Entra administrator consents to the updated permission set, and write tools are enabled for the Claude organization in Organization settings > Connectors. Yusuf's existing searches are unaffected either way, since read and search tools work the same whether or not write tools are enabled.